Which key should a nightly reporting job carry? Mei-Lin, a platform engineer at a game studio, is building a job that displays the fallback Claude Code configuration on an internal dashboard, and she has to request a credential from the organization's administrator.

The job calls `GET /v1/organizations/claude_code/managed_settings/rbac_group_default`, which returns the default Claude Code managed settings. Its accepted credential is an organization-level Admin API key with the `read:claude_code_managed_settings` scope, so Mei-Lin should ask for both properties: the organization level and that scope. The key can be sent as a bearer token:

```bash
-H "Authorization: Bearer $ANTHROPIC_API_KEY"
```

A valid key is not enough on its own. The Claude Code Managed Settings API is in beta for Claude Enterprise organizations only, and each request also needs `anthropic-beta: ce-claude-code-managed-settings-2026-10-06`.